The smb-onboard skill in Anthropic's Small Business plugin gives Claude a pattern for recommending connections: state the function needed, then ask what the owner uses, without naming a vendor. Its example concerns customer follow-up. Claude says, "For customer follow-up, the two pieces I'd want are a CRM and your inbox," and then asks, "What do you use for a CRM today?" A CRM is a customer relationship management tool.